**Validating and managing external keys from TypeScript**

Validating an organization's external key is a POST to the key's `/validate` sub-path, answered with an `ExternalKeyValidateResponse`. Removing a key is a DELETE that answers with an `ExternalKeyDeleteResponse`, and listing keys is a GET typed `ExternalKeysPageCursor`. Creating (POST to /v1/organizations/external_keys), reading (GET) and updating (POST) each return an `ExternalKey`. Anthropic's TypeScript SDK places `validate`, `delete`, `list`, `create`, `retrieve` and `update` on `client.organization.externalKeys`.

```ts
// POST /v1/organizations/external_keys/{external_key_id}/validate
client.organization.externalKeys.validate(externalKeyID)
// DELETE /v1/organizations/external_keys/{external_key_id}
client.organization.externalKeys.delete(externalKeyID)
```